On Monday, a support team lead named Wen notices that her agents can have Claude look things up across the company's connected sources, which they could not do on Friday. She asks the workspace administrator whether this was switched on for everyone.

The capability is the "Ask your org" setting, which lets members search across the organization's connected sources. Changes to it are recorded in the Compliance API activity feed. The administrator calls `GET /v1/compliance/activities`, finds the `ClaudeOrganizationSettingsUpdated` activities, and scans each `updates` array for the type `ask_your_org_enabled`:

```json
{
  "type": "ask_your_org_enabled",
  "previous_value": false,
  "current_value": true
}
```

`previous_value` and `current_value` are booleans that give the setting before and after the change. Both are optional and can be null, so a script reading them should allow for that.